**Q: What if the model hands back junk, like a word, index 57 out of 20 documents, or too many numbers? Does the Cookbook reranker check?**

Yes. The Python function `rerank_results` in the Claude Cookbook guide "Retrieval augmented generation" (July 2, 2024) applies three checks to the document indices that Claude (`claude-haiku-5-5`) returns. An item that raises `ValueError` on `int()` conversion is skipped. An index that is not below `len(results)` is dropped, so 57 out of 20 documents is removed. Finally, at most the first `k` remaining indices are kept.

```python
for idx in indices_str.split(","):
    try:
        relevant_indices.append(int(idx.strip()))
    except ValueError:
        continue  # Skip invalid indices

relevant_indices = [idx for idx in relevant_indices if idx < len(results)]
reranked_results = [results[idx] for idx in relevant_indices[:k]]
```

In this code, `indices_str` is the comma-separated text from Claude's reply and `results` is the list from vector search.